**Deleting a Bundle or changing its connectors**

Someone who wants to remove a Claude Tag Bundle, or change which connectors it includes, has to do that in claude.ai, because the Claude API offers neither action. Creating a Bundle and editing it work differently: either claude.ai or the beta Claude Tag organization API will do, apart from API updates to Bundles managed in claude.ai, which fail with 400. A Bundle here means a named set of access for Claude in a Slack channel or workspace.